**Questions teams ask before moving an integration to Claude Haiku 5.5**

*Does Claude Haiku 5.5 verify the thinking blocks that I send back?*
Yes. It is one of the Claude API models with preserved thinking, together with Claude Fable 5.2, Claude Mythos 5.2, Claude Fable 5.1, Claude Mythos 5.1, Opus 5.5 and later, and Sonnet 5.5 and later. On any of them, keep the history append-only: add new turns at the end and leave earlier content as it was sent.

*What exactly gets verified?*
Every `thinking` block carries a `signature`. It records the conversation that led to the block, meaning the top-level `system` prompt, the set of `tools` and all preceding messages, and it also records which model produced the block. When you replay the transcript, the API rebuilds that record from your request and requires the two to match.

*My code never touches old turns. Will I see any difference from this check?*
No, provided that nothing already sent changes, including indirectly. An integration that meets that condition never notices the conversation check.

*We route some turns to another model. Is an unchanged history enough?*
Not by itself. A second, independent model check determines whether the model handling the current request can read a particular thinking block at all. It becomes relevant when a conversation changes models partway through.

*We already keep our prefix stable for prompt caching. Is there more work?*
The two disciplines are very nearly the same, and a harness that is already append-only for caching pays nothing extra. In the other direction, most edits that invalidate thinking also restart the prompt cache, so repairing one usually raises cache-hit numbers as well.